Some tools take minutes, such as a test suite run, while others, such as listing packages, can be answered at once. To run the slow kind in the background with a Claude model that supports async tools, a developer writes code around direct Messages API requests. That code launches the slow work, responds when Claude calls the wait tool, delivers the outcome later as a late result, and closes out any call that it stops. Code of this kind is called an async tool loop.